**Long-running research threads are open on `claude-mythos-5-1`. Must we wait for them to finish before upgrading, so the reasoning isn't lost?**

Waiting isn't needed for that reason. Claude Mythos 5.2 reads Claude Mythos 5.1's thinking blocks, the content that holds the model's earlier reasoning, so a thread that moves onto `claude-mythos-5-2` keeps it.

The compatibility runs one way. Claude Mythos 5.1 can't read blocks from Claude Mythos 5.2. Send an upgraded thread back to the older model and the API drops those newer blocks while the request succeeds, so no error signals the loss.

Both points assume access: Claude Mythos 5.2 is available only to organizations verified through Anthropic's verification programs, such as the Cyber Verification Program.